**Q: Browser use tool, several actions in one turn, second one fails. Keep going with the rest?**

Stop there. When Claude returns several member tool calls of the browser use tool in a single turn, that's called a batch action, and the Claude API's rules for it are tighter than for custom tools. Run the calls sequentially, in the order they appear, and halt at the first failure. The computer use tool follows the same rule.

The calls after the failed one still need a `tool_result` each, sent together with the others in the next user message. Their wording isn't up to you: the computer use tool and the browser use tool each define the exact text to return for skipped calls, so use the text specified for the tool you're running.